`new BetaManagedAgentsTextBlock("Hello Claude!")` compiles in v13 of the Claude API C# SDK, which targets API version `2026-10-21`. Required properties with only one possible value are now filled in by the constructor, and a class left with exactly one required property gains a constructor that accepts it. When no required property remains at all, the constructor is called with no arguments. Both classes below are beta types:

```csharp
new BetaManagedAgentsTextBlock("Hello Claude!");
new BetaManagedAgentsAlwaysAllowPolicy();
```